# Memo to the platform team: can our stack use Resumable Messages?

You asked whether Resumable Messages, the Claude feature that lets a paused turn continue with a resumption token, fits the environments under consideration.

**Status and terms.** It is a beta feature, enabled with the `resumption-2026-10-08` header. It is provided under our agreement with Anthropic, such as the Commercial Terms of Service, and the Beta Services section of the Service Specific Terms.

**Where it runs (beta everywhere).**

- Claude API
- Claude Platform on AWS
- Microsoft Foundry
- Claude Models on Google Cloud, both Anthropic managed and Google managed
- Amazon Bedrock, except AWS GovCloud
- Amazon Bedrock (bedrock-runtime), except AWS GovCloud, and through InvokeModel only; Converse isn't supported

**Models by family.**

| Family | Model IDs |
|---|---|
| Opus | `claude-opus-5-6`, `claude-opus-5-5`, `claude-opus-5`, `claude-opus-4-8` |
| Sonnet | `claude-sonnet-5-6`, `claude-sonnet-5-5`, `claude-sonnet-5` |
| Haiku | `claude-haiku-5-5` |
| Fable | `claude-fable-5-2`, `claude-fable-5-1`, `claude-fable-5` |
| Mythos | `claude-mythos-5-2`, `claude-mythos-5-1`, `claude-mythos-5` |

**Effect on code we already have.** For a request that enables the feature, its rules take the place of the steps that other features prescribe for the same stop.

**Effect on model fallback.** The Claude SDK's fallback middleware returns an error for any request that enables Resumable Messages. Server-side fallback is the replacement where it is available, so confirm its availability for each environment. When the SDK resumes automatically, server-side fallback is limited to the first request of a turn.